Result modification, in the beta tool runner of the Claude SDKs, means mutating what a tool returned before it goes back to Claude. The runner normally executes your tool functions and forwards their results automatically, but it leaves room to change a result on the way. Two typical edits are adding `cache_control` so that prompt caching applies and transforming the tool's output. This is a feature of the SDK helper rather than a separate Claude API parameter.